Some tasks are handled more reliably by traditional programming than by token generation, some call for several kinds of expertise at once, and some work moves between Claude apps, Claude Code, and the API. Anthropic addresses these cases with folders that can carry executable code, that stack together while Claude picks and coordinates them automatically, that share one format everywhere, and that load only what is needed at the moment it is needed. These folders are Agent Skills, which Anthropic sums up as composable, portable, efficient, and powerful.